**Decision Guide: Can Our Organization Run Claude Enterprise In-App Surveys?**

In-app surveys are short cards inside Claude that ask team members how Claude is helping them. Four questions settle whether an organization can use them and how much it can shape them.

*Which account type does the organization have?* Anthropic has made in-app surveys generally available for Claude Enterprise, and the feature is aimed at IT and admins on Enterprise accounts.

*Does the organization use customer-managed encryption keys?* That setup does not rule the feature out. Surveys can now be enabled for organizations that use customer-managed encryption keys.

*Does the organization have a HIPAA configuration?* In that case the answer is no for now, because in-app surveys aren't currently available with a HIPAA configuration.

*How much control does the organization need over the survey?* Admins hold the decisions about both content and delivery:

- They can change a question or remove it.
- They choose who gets a survey.
- They decide when it runs.
- They pick where it appears.

An Enterprise organization with customer-managed encryption keys and no HIPAA configuration can therefore enable surveys, and its admins can set the questions, audience, timing and placement.